**Q: The Bitmovin plugin in the Claude marketplace is marked "Verified". I read that as Anthropic having confirmed who the developer is. Am I right?**

You are. Verified is a developer tier in the Claude plugin marketplace on claude.com, and Verified plugins come from developers whose identity Anthropic has verified. The Bitmovin plugin carries that tier. As the marketplace words it, the label is a statement about the identity of the developer who supplies the plugin. The plugin itself teaches Claude how to integrate the Bitmovin Web Player SDK (v8 and Player Web X), and it includes skills for Bitmovin encoding and Bitmovin Observability.